Where do the model name, the token limit and the conversation go when a Claude call becomes part of an asynchronous batch? They move one level down. In the Message Batches API, each batch entry has a `custom_id` that identifies it, and `model`, `max_tokens` and `messages` are nested in that entry's `params` object. This TypeScript call submits one such entry:

```typescript
import Anthropic from "@anthropic-ai/sdk";

const client = new Anthropic();

await client.messages.batches.create({
  requests: [
    {
      custom_id: "request-2",
      params: {
        model: "claude-opus-5-6",
        max_tokens: 16000,
        messages: [{ role: "user", content: "Explain quantum computing basics" }],
      },
    },
  ],
});
```